**My cost bake-off has Claude Opus and Claude Sonnet models in it. I left out Claude Fable 5.1, figuring it couldn't compete on price. Mistake?**

Probably, so add a row for Claude Fable 5.1 at `low` effort. Effort is the main control for trading intelligence, latency, and cost, and `low` is the lowest of its five levels. At that level, Claude Fable 5.1 is often competitive with Claude Opus and Claude Sonnet models on cost per task while scoring higher. It belongs in the comparison wherever you would otherwise run a smaller model at a higher effort level.

"Often" is not "always," so let your evals decide. Also note that at `low`, Claude Fable 5.1 calls search and retrieval tools less frequently, which matters for tasks that depend on lookups.